**Delivering a reminder: PayPal compared with Airwallex in invoice-chase**

The invoice-chase skill, part of Anthropic's small-business plugin, treats reminder delivery differently depending on the system involved.

| | PayPal | Airwallex |
|---|---|---|
| Can it send a reminder? | Yes, but only to a customer with an active PayPal account | No; an invoice has no send-reminder or notify tool |
| Role of the owner's mail | Fallback: a draft is queued after a send error | Every reminder goes through the mail connector, or comes back as copy |

When a PayPal send returns an error, the skill tells Claude to report the fallback as "PayPal send failed for [customer] — queued as [mail app] draft instead" and not to drop the reminder silently.

For Airwallex, the skill cites Airwallex's own billing skill, which says there is "no API to email invoices directly". The email carries the invoice's `hosted_url` as the pay link, but that field exists only when `collection_method` is `CHARGE_ON_CHECKOUT`. An `OUT_OF_BAND` invoice may have only `pdf_url`. In that case Claude links the PDF and tells the owner that the customer will pay by bank transfer.

Airwallex does have one route that emails a customer: `create_payment_link` accepts a `shopper_email` and sends the link from Airwallex. The skill rules it out for reminders, which are meant to be the owner's message, in the owner's voice, from the owner's mailbox.

One rule applies to the whole batch. Claude is never to draft two separate reminders for the same customer. All of that customer's overdue invoices go into one email with a total amount and a list of invoice numbers, since two emails look disorganized and may trigger a spam filter.